`/v1/organizations/analytics/usage` and `/v1/organizations/analytics/cost` serve usage and cost analytics, a beta feature of the Claude Admin API. Each has a `list` method in the Python SDK, found at `client.beta.organization.analytics.usage.list` and `client.beta.organization.analytics.cost.list`. The `ant` CLI provides one command for each:

```bash
ant beta:organization:analytics:usage list
ant beta:organization:analytics:cost list
```